Claude models are the reasoning component of Claude Code, which uses them to understand code and think through tasks. Working inside Claude Code, Claude can read code in any language, understand how components connect, and figure out what has to change to accomplish the user's goal. Faced with a complex task, it breaks the work into steps, executes those steps, and adjusts according to what it learns.